Last month Hana added a monitoring key for Claude, and people across Slack could use it through Claude the moment she saved. Today she added a second key for the same service the same way, and it works nowhere. She wonders whether she mistyped it.

The difference is expected in Claude Tag. The first credential added for a service from the **Claude's connectors** tab is on in every workspace and channel as soon as it is saved. When the service is already on that tab, a new credential starts off everywhere until the admin chooses where it applies. The same rule holds for a custom connector whose host is already on the tab.

Hana opens the connector's page and picks the places for the second key under **Assign access**. For any first credential, she should expect organization-wide Slack reach on saving unless she takes a narrower route.